Filesystem access scope is a Medium-concern indicator in the risk tier assessment that enterprises apply to Agent Skills before approving deployment. Reviewers look for three things: paths outside the Skill directory, broad glob patterns, and path traversal with `../`. The concern in each case is that the Skill might access data it was not intended to reach.